**How many text items fit in one Claude Managed Agents system message**

At least 1 and at most 1,000 text items go into a single system message sent to a Claude Managed Agents session. Each item has the shape `{"type": "text", "text": "..."}` in Python. The range applies to the `content` field of the `system.message` event, which C# and Go code spells `Content`. Managed Agents is in beta, and this event needs a model that supports mid-conversation system messages.